Three handling limits apply to a cease-and-desist triage memo prepared for a lawyer or legal professional: no forwarding, no sharing with the counterparty, and no attaching it to an insurance tender unless it has been scrubbed. The memo records a first-pass merit read and response posture, is treated as attorney-client and/or work-product material, goes into storage alongside privileged matter material and follows house conventions for privilege marking. These terms form the notice that `/ip-legal:cease-desist`, from Anthropic's claude-for-legal ip-legal plugin, inserts for that role.